**`@anthropic-ai/sdk` 0.136.0 as the dividing line**

`@anthropic-ai/sdk` 0.136.0 is the TypeScript Claude SDK version from which `betaZodTool()` and `betaTool()` accept `eager_input_streaming` as an option. The field makes a tool's input stream unbuffered and without server validation. Older versions attach it by spreading the helper's result:

```ts
const tool = { ...betaZodTool({...}), eager_input_streaming: true }
```

For the Python tool runner (beta), the decorator argument is passed through:

```python
@beta_tool(eager_input_streaming=True)
```